"Test incrementally" is the sixth and last step in the Zoom plugin's recipe for implementing a Zoom Windows Meeting SDK feature, found in anthropics/knowledge-work-plugins. It has three stages. The developer begins with event logging only, then verifies that the events fire correctly, and after that adds action methods, the controller calls that change state, one at a time.